A QA tester is writing cases for a Zoom integration's backend and needs the expected response for each way a request can be turned away.

The backend follows the authorization decision flow from the authorization-patterns reference of the partner-built Zoom plugin for Claude (`anthropics/knowledge-work-plugins`), an example design for a developer's own application. That flow assigns one response to each failed check:

- A request with no token returns 401 Unauthorized.
- An invalid token returns 401 Invalid Token.
- A token missing required scopes (the OAuth permissions for the operation) returns 403 Insufficient Scope.
- A lack of resource access returns 403 Forbidden.

The checks run in that order and the first failure decides the response, so each test has to pass the earlier checks to reach a later one. To see 403 Forbidden, the tester sends a valid token that has the required scopes but no access to the resource.